Moving a farm co-op's crop-advisory service to Claude Platform on AWS went smoothly until deployment, when requests began returning 401. A month later a 402 followed, and the developer went looking for payment settings in the wrong place.

On Claude Platform on AWS, both errors can lead back to AWS. A 401 `authentication_error` signals a credential problem, and on this platform that can also mean faulty AWS credentials or a faulty SigV4 signature, the AWS signature attached to the request. Both deserve a check when a 401 appears.

A 402 `billing_error` signals an issue with billing or payment information. On Claude Platform on AWS, the payment details to check are in AWS Marketplace. The Claude Console is where to check them for organizations that don't use Claude Platform on AWS.